**Q: I want my agent to watch three different things on one MCP server: new emails, new pushes and incidents. Can I batch them into a single poll call?**

No. In the MCP Events extension, as accepted in SEP-3415 (Final status, created 2026-10-05), an `events/poll` request carries exactly one subscription. A subscription is an event type `name` together with its `arguments`, so three things to watch means three subscriptions, and the client runs a separate poll loop for each. Every loop sends its own `events/poll` request and passes back the cursor that its previous response returned. Polling is done by the client SDK as a protocol-level operation, so these loops are not LLM tool calls. SEP-3415 is a historical record of the accepted design, and the current MCP specification is authoritative if anything changed later.